**Allowed pairings of `temperature`, `top_p` and `top_k`**

`top_k`, where a model accepts it, may accompany either `temperature` or `top_p` in a Claude API request. The pairing that fails is `temperature` with `top_p`. It returns a 400 error on Claude 4.7 and later models, Claude Mythos Preview, Opus 4.6, Sonnet 4.6, Opus 4.5 and Haiku 4.5, and default values don't avoid it. This pair works on Claude Haiku 4.5 without thinking under version `2023-06-01`:

```json
{"temperature": 0.5, "top_k": 10}
```